**First time using the Claude SDK for long agent runs. Is enabling resumption enough for the tool runner to carry on through pauses?**

These are two separate things. Passing `resumption` enables Resumable Messages (beta) on the request, and the SDK accepts that parameter in its beta Messages methods, so make the call through those.

Whether the SDK continues the turn for you depends on automatic resuming. When it's in effect, both the tool runner and the thread helper resume a paused turn on their own. Without automatic resuming, a tool runner stops when the turn hits `max_tokens` or the server timeout, and resuming the turn is left to your code.